**Q: What do I get per skill when I list skills with the Claude API? I want to know what to parse.**

The example 200 response for List Skills (`GET /v1/skills`) shows seven fields on each Skill object in the `data` array:

```json
{
  "data": [
    {
      "id": "skill_01JAbcdefghijklmnopqrstuvw",
      "created_at": "2024-10-30T23:58:27.427722Z",
      "display_name": "display_name",
      "latest_version_id": "latest_version_id",
      "source": {
        "type": "custom"
      },
      "type": "skill",
      "updated_at": "2024-10-30T23:58:27.427722Z"
    }
  ],
  "next_page": "next_page"
}
```

Those fields are `id`, `created_at`, `display_name`, `latest_version_id`, `source`, `type` and `updated_at`. Two of them deserve care when parsing. In the response, `source` is an object such as `{"type": "custom"}`, even though the `source` query parameter is a plain string. The Skill's own top-level `type` is a different field, with the value `"skill"`.